Operators preparing a self-hosted runner for Claude Code 2.1.339 have two things to check. A wrapper script that passes on a fixed list of variables must include `CLAUDE_CODE_RUNNER_FORWARDER_ORIGIN`, `CLAUDE_RUNNER_API_BASE_URL` and `SESSION_INGRESS_URL`. Ahead of the update, the host's `settings.json` should also hold what sessions need: the model, sandbox hosts, allow rules and folders written with full paths. That second step comes from a breaking change to `--trust-workspace false`.